**As I understand it, the Military and Veteran Family Assistant only has local listings for one part of Virginia so far. Do I have that straight?**

That matches its marketplace listing. The Military and Veteran Family Assistant, a connector that gives Claude a reviewed list of programs for military and veteran families, is currently in pilot, and the local resources it includes are for the Hampton Roads region of Virginia. It also carries programs that work from anywhere, so a family living outside Hampton Roads can still look for help among those. The difference is that the region-specific entries described for the pilot are the Hampton Roads ones.